**When Zoom posts an event to my webhook, I should check it against my Server-to-Server OAuth access token, shouldn't I? It's the same integration, after all.**

No. The "Server-to-Server OAuth With Webhooks" guide in the partner-built Zoom plugin for Claude, from Anthropic's knowledge-work-plugins repository, addresses this directly: webhooks do not "use" your Server-to-Server (S2S) token. Zoom pushes webhooks to your endpoint, and they are verified via webhook secrets or signatures. The S2S access token belongs to the other direction, where your backend makes server-side calls to the Zoom REST API. In the guide's words, "REST API calls and webhook ingestion are separate authentication planes." One backend can do both jobs, with the token on its outgoing API calls and secret or signature verification on incoming events.